Overreliance, in Agent Skill authoring on Claude Platform, describes Claude reading the same file repeatedly. It is a reason to consider whether that content belongs in the main `SKILL.md` file instead. Its counterpart is ignored content, a bundled file that Claude never accesses. Such a file might be unnecessary, or it might be poorly signaled in the main instructions. Authors watch for both patterns as they iterate on a Skill.